The plant's rates file is the second of two routes for storing a commercial rate in the Claude for Manufacturing plugin. It is a `## Plant rates` block that step 10 of the `onboarding` skill writes after the plant has seen the values and said yes. The block is kept on the private `Plant rates: <company>` page in the user's Claude account. With this route, the profile's `### Commercial rates` section records only each rate's state. It serves anyone who cannot set an environment variable, including every Cowork user.